Aurora is a connector for Consilio data, listed among the plugins in the Claude marketplace. It is read-only, meaning that Claude can look up and retrieve Consilio information through it but does not change that information. Once the connector is added, Claude has access to the user's Consilio engagement data, document data and other data. The marketplace listing sums up its job in one line: "Search your Consilio matters, docs, and more."